**Q: My understanding is that the DCF sensitivity in the initiating-coverage report has to be a color-coded grid. Have I got that right?**

Yes. Anthropic's initiating-coverage report template, in the anthropics/financial-services repository, labels this a critical format: the discounted cash flow (DCF) sensitivity analysis, in dollars per share, must be shown as a two-way heat map table. It sets WACC (weighted average cost of capital) against the terminal growth rate. Colors run from green for higher values through yellow for mid values to red for lower values, and a line reading "Source: [Firm Name] estimates." sits beneath. In the template's example grid, WACC runs from 8.0% to 12.0% down the rows and terminal growth runs from 2.0% to 4.0% across the columns.